SECURITY.md is a file that Anthropic advises open-source maintainers to publish, stating who to contact and what to expect after making contact. In "Preparing your security program for AI-accelerated offense," Anthropic says AI-assisted scanning means maintainers will receive more vulnerability reports than before, some valuable and some automated noise. A clear intake process helps tell the two apart and signals to good-faith reporters that their effort will not be wasted.